**Getting legal skills and scheduled agents running in Cowork**

A lawyer who wants skills that trigger on their own when relevant, slash commands behind `/`, and scheduled agents that follow the cadence in their frontmatter gets all three by adding a plugin in Claude Cowork. There are two routes. One is to zip up a plugin directory and upload it as a custom plugin file. The other is to pick plugins through **Browse plugins**. Both begin in the **Cowork** tab with **Customize** in the left sidebar. This is the Cowork install path for Claude for Legal, published at `anthropics/claude-for-legal` on GitHub.